To learn where an uploaded file lands inside the container for a deployment's sessions, start with the default location, `/mnt/session/uploads/<file_id>`, where the placeholder stands for the ID of a file uploaded earlier. A deployment is a configured instance of an agent in Claude Managed Agents. The Anthropic Terraform provider reports both values, as the read-only attributes `mount_path` and `file_id`, under `resources.file` in its `anthropic_beta_deployment` data source.